A marketing agency's audit script marks a campaign-planning plugin as clean. Meanwhile a newer build, one that adds an MCP server, is stored but not yet given to members, and the script shows no trace of it.

On a plugin object in the Plugins API (Claude Enterprise only), `reach` and `content_scan` describe the served version, the one members receive. To cover a newer unserved version, compare `latest_version_id` with `served_version_id`. When they differ, list the plugin's versions and check those too:

```
GET /v1/organizations/plugins/{plugin_id}/versions
```

A second limit affects old builds. `reach`, the summary of how far a version reaches on members' machines and beyond, is a stored value. The server normally works it out when the version is stored, under the rules of that time, so an older version's value can understate its reach.